Since no person typed the forecast, the developer of a wildlife photography planner tucked it into Claude's own turn, right next to the call that asked for it. The Claude Messages API places it elsewhere. A function's output travels in a `user` message, wrapped in a `tool_result` block, and that message follows the `assistant` message containing Claude's `tool_use` call. The two blocks are tied together by matching IDs: `tool_use_id` repeats the `id` from the call.

```json
{
  "role": "user",
  "content": [
    {
      "type": "tool_result",
      "tool_use_id": "toolu_01T1x1fJ34qAmk2tNTrN7Up6",
      "content": "Morning fog, then sun. High of 64°F, wind 15 mph."
    }
  ]
}
```

The developer moves the forecast into a message of this shape and copies the ID from the `tool_use` block, the value beginning `toolu_` in this example, not the response's top-level `id` beginning `msg_`.